**Isolated, yet able to call tools**

Isolation from the host application does not cut an in-chat interface off from Model Context Protocol (MCP) tools. A secure postMessage channel connects the interface to the host, and tool calls go through it. Besides asking for tool calls, the interface is able to send messages, update the context of the model in the conversation, and take in data that the host provides. This mix of isolation and communication is how MCP Apps operate.